**Headers get dropped when we queue Inference hooks payloads for a background worker. Have we lost the delivery ID?**

No, it is in the body as well. For Inference hooks (available only to Claude Enterprise organizations), the `webhook-id` header on each signed `POST` that Anthropic sends to your AI security server equals the `request_id` field in the request body. Your HTTP handler can take the value from the header, and the worker can take it from the payload. In Python:

```python
import json

# In a BaseHTTPRequestHandler method
delivery_id = self.headers.get("webhook-id")

# In the worker, given the raw body
delivery_id = json.loads(body)["request_id"]
```

Both lines yield the same identifier. It is unique for each delivery and is reused by a connection-failure retry, so either source works for deduplication.